**`sshHostAllowlist` (beta) and jump hosts in Claude Desktop**

`sshHostAllowlist`, a beta managed configuration key in Claude Desktop, started covering jump hosts in v3.1623.0 (2026-10-20). From that release, the jump hosts of an SSH session had to be on the list too, matched by `HostName`. The rule applied to jump hosts set with `ProxyJump` and to a `ProxyCommand` written in this form:

```
ssh -W %h:%p host
```